An administrator starts a long traffic test against an MCP server, then hears from a teammate that the environment is needed right away. He has to stop, but would like to keep the numbers gathered so far.

In an MCP Inspector load run, pressing Ctrl+C once does that, and so does sending SIGTERM. The first signal stops new calls, lets the in-flight ones finish, and prints the summary of what completed with `stoppedEarly.reason` set to `interrupted`. The process then exits `130`, with `interrupted` as the envelope's `code`.

No threshold is checked on an interrupted run, so a limit such as `--load-max-p99 250` neither passes nor fails it. If he cannot wait for the in-flight calls to finish, a second Ctrl+C exits `130` immediately.